**Claude can't find `npm` or `node` in my desktop session**

*Both are installed, I swear. Yet in the Claude Desktop Code tab, Claude acts like the commands don't exist.*

Work through three checks. Open your regular terminal and run the tools there to confirm they actually work outside the app. Then look at your shell profile and make sure it sets up PATH properly. Finally, restart the desktop app, which reloads environment variables.

The same steps apply to any CLI command that Claude can't locate in a Code tab session, not only `npm` and `node`.